**Moving correcting entries into an accounting system**

Once a reconciliation has produced journal entries and the user has checked that they look right, the next step is getting them into the accounting system. An importable CSV file serves that purpose. In Cowork, the workspace in Claude where the reconciliation was run, the user continues the conversation, confirms the entries, and asks Claude to deliver them in CSV form.